**Choosing a time resolution for Claude API token usage**

How finely you want to see token consumption determines how many intervals one request can return. Minute-level detail allows up to 1440 buckets, which spans 24 hours, and is requested with `1m`. Hour-level detail allows up to 168 buckets, or seven days, with `1h`. Daily analysis allows up to 31 buckets with `1d`. The chosen value goes in the `bucket_width` query parameter of the Messages Usage API, the Anthropic Admin API endpoint `usage_report/messages`.